**Since adding a server tool to our message thread, late async results began failing with 404 after Claude ends its turn. Coincidence?**

It's an expected limit of message threads in the Claude Messages API. When a thread's `tools` includes a server tool, a late result (one delivered afterward for an earlier async call) sent after a response that ended the turn is expected to return 404 `thread_not_found`.

A second case involves unfinished work. After a response with an unfinished server tool call, MCP connector call, or run of Claude's code, expect the same error for a late result and also for a running result, which reports a call still in progress.

Recover by replaying your own copy of the conversation, result included, in a new create request.